A support lead at a small tutoring company has collected a week of complaints about the company's Android app, which runs live video lessons on the Zoom Video SDK. Before handing them to a developer, she wants to sort them into a few recognizable kinds of failure.

The partner-built Zoom plugin in Anthropic's knowledge-work-plugins repository includes a troubleshooting guide, "Android Common Issues", under its Video SDK skill. It groups problems into four: an invalid token or a join that fails, local video or audio that does not start, remote tiles that do not update, and build problems after an SDK upgrade. Each heading comes with two short checks. She can file "can't get into the lesson" under the first, "my camera stays dark" under the second, and "the other student's square is frozen" under the third.